**Where the workspace ID goes on Google Cloud**

*On Claude Platform on AWS I passed my workspace in a header when archiving a vault credential. I figured Google Cloud worked the same way. What's the URL there?*

It works differently. On Google Cloud (Anthropic managed), the project and the workspace ID are both part of the URL. The beta Archive a Credential call is a `POST` to:

```
https://claude.googleapis.com/v1/projects/$ANTHROPIC_GOOGLE_CLOUD_PROJECT/locations/global/workspaces/$ANTHROPIC_GOOGLE_CLOUD_WORKSPACE_ID/invoke/v1/vaults/$VAULT_ID/credentials/$CREDENTIAL_ID/archive
```

The host is `claude.googleapis.com`, the location segment is `global`, and after `/invoke` comes the usual Claude API path, `/v1/vaults/{vault_id}/credentials/{credential_id}/archive`. That leaves four values to fill in: project, workspace ID, vault ID and credential ID. Anthropic's Google Cloud example does not send the `anthropic-workspace-id` header that the AWS example uses.